Amplitude is a plugin listed in the Claude plugin marketplace on claude.com, at claude.com/marketplace/plugins/amplitude. Its purpose, as the listing states it, is to let a person work with Amplitude the way an expert analyst would. The listing's own summary line reads "Use Amplitude like an expert," and it then names the analytics tasks the plugin handles. The plugin shares its name with the Amplitude product it operates on.